**`vm_bundles` and Cowork's between-task data**

`vm_bundles` is a folder in the Claude Desktop data folder that holds the disk images of the virtual machine Cowork (local mode) uses to run shell commands. Claude Desktop doesn't delete it automatically, even with the HIPAA configuration applied. The same is true of everything in `local-agent-mode-sessions` other than the task folders, namely the data Cowork keeps between tasks, such as memory and plugins. Deleting either is the organization's responsibility.